**Getting the conversation out of a tool runner after a pause**

To resume a turn that the Claude API paused server-side, Python code needs the messages that the tool runner has accumulated plus the paused assistant reply. One working approach captures the runner's request parameters in an empty dict through a callback that hands them back untouched, so reading them changes nothing. The Claude Cookbook zoom-tool recipe, published November 22, 2025, does this with `set_messages_params` on a `client.beta.messages.tool_runner` object from the Anthropic Python SDK:

```python
final = runner.until_done()
if final.stop_reason == "pause_turn":
    snapshot = {}
    runner.set_messages_params(lambda params, _out=snapshot: (_out.update(params), params)[1])
    messages = [*snapshot["messages"], {"role": "assistant", "content": final.content}]
```